The "Import memory to Claude" card on the home screen is one of two entry points for a memory import in Claude's legacy memory experience; clicking "Get started" on it opens the import flow. The other entry point is in Settings > Your Claude (Settings > Capabilities in the older Settings layout), where the Memory section has an "Import" option. Enterprise plans on the legacy memory experience can't currently import memory.